**The `content` list on a tool runner's final message**

`content` (`Content` in C#) on the final message from Anthropic's beta tool runner is a list of content blocks, so the answer has to be picked out of its text blocks. Each SDK has its own test:

```python
for block in final_message.content:
    if block.type == "text":
        print(block.text)
```
```csharp
foreach (var block in finalMessage.Content)
{
    if (block.TryPickText(out var textBlock))
    {
        Console.WriteLine(textBlock.Text);
    }
}
```

TypeScript checks `block.type === "text"`, and PHP checks `$block->type === 'text'`.